**A plain log of todo activity**

For a running log instead of a rendered progress display, a TypeScript program can print one line per new todo and one per status change. It iterates `query()` from `@anthropic-ai/claude-agent-sdk`, skips non-assistant messages, and scans `message.message.content` for `tool_use` blocks named `TaskCreate` or `TaskUpdate`. The session must have the task-tracking tools. One limit: new-task lines show a subject but no assigned ID, so later updates can't be traced back to them without capturing IDs another way. This fragment goes inside the message loop:

```typescript
if (message.type !== "assistant") continue;
for (const block of message.message.content) {
  if (block.type !== "tool_use") continue;
  if (block.name === "TaskCreate") {
    console.log(`+ ${(block.input as { subject: string }).subject}`);
  } else if (block.name === "TaskUpdate") {
    const input = block.input as { taskId?: string; id?: string; task_id?: string; status?: string };
    const taskId = input.taskId ?? input.id ?? input.task_id;
    if (taskId && input.status) console.log(`  ${taskId} -> ${input.status}`);
  }
}
```